**Checking and correcting what Claude Tag remembers**

When Claude Tag (Claude in Slack, on Team and Enterprise plans) has saved something wrong or outdated, there are two ways to review it. Any person in the channel can simply ask Claude Tag what it remembers and curate the memory from that conversation. An Owner has direct access to the store itself, with the ability to read it, edit it, or delete it. For that, the Owner goes to the page for the workspace or channel, opens the ⋯ menu, and chooses View memory files.